A freelance translator asks her AI assistant which client deadlines are coming up and gets nothing useful, because the assistant cannot see the workspace where she keeps her jobs. She wants to know what links the two and what has to happen first.

Her workspace is in MeisterTask, and the link is the MeisterTask MCP server, described in MeisterTask's listing in the Claude marketplace on claude.com. An MCP server here is the connecting piece: in the listing's words, it "connects your MeisterTask workspace to your AI assistant." The condition is authorization. The listing introduces the assistant's abilities with "Once authorized," so the assistant acts on the workspace after it has been authorized. From that point it can search her tasks, projects, and notes, plan projects, and read and edit Notes. The listing offers an "Add to Claude" button for connecting it.